`contact_center_outbound_campaign_contacts:read:admin` and `contact_center_outbound_campaign_contacts:write:admin` are Zoom classic OAuth scopes for the individual contacts inside an outbound campaign contact list. The Zoom plugin's classic scopes reference in anthropics/knowledge-work-plugins associates the read scope with getting a list's contact and listing a list's contacts. It associates the write scope with creating a contact, updating a contact and removing a contact on a campaign contact list.